**Query plan of the S&P Global IB/M&A tear sheet**

The query plan in the investment banking / M&A reference of S&P Global's tear-sheet skill (GitHub repository anthropics/financial-services) has six queries:

1. Profile and identification
2. Segments and financials
3. Valuation and comps (comparable companies)
4. The company's own M&A activity over the last 5 years
5. Comparable transactions, data permitting
6. Relationships and ownership

Claude is told to begin with these six. When a query returns incomplete results, the instruction is to break it apart and follow up.